The orchestrator of the GL Reconciler managed-agent template, in Anthropic's anthropics/financial-services repository, does not touch untrusted documents such as counterparty or custodian statements. It has four tools: `Read`, `Grep`, `Glob` and `Agent`. Its connectors are the read-only general ledger MCP and the read-only subledger MCP, and it is the only tier in the template's security table (`reader`, orchestrator, `resolver`) that lists any connectors.